Sachin Malhotra's central lesson from scaling Anthropic's test impact analysis service, stated in his September 2026 article, is to "always plan for the exponential." He argued that the common techniques of bigger machines, parallelizing and restarting each bought a fraction of the time they did a year earlier. A complete redesign also takes a fraction of the time, he said, and is more sustainable now that writing code is no longer the bottleneck. He anticipates that horizontally scaled test selection architecture will become industry standard as teams running agents create more pull requests and more tests.